**Reading plan output from the Anthropic Terraform provider: a catalog of signals**

Each entry describes something you can see after a change was made outside Terraform.

**"Skill changed outside Terraform."** Someone published a version of an `anthropic_skill` without going through your configuration. The plan can't show how the files differ. It proposes to publish your declared files as a new version, and the next apply carries that out.

**A warning that an object is gone, with a proposal to create it.** The object was deleted or archived elsewhere. Applying the plan creates it again.

**An error where you expected that warning.** Check the object type and your credential. For service accounts, workspace service accounts, and federation resources, a federation profile or login that lacks the `org:admin` scope receives an error instead of the warning.

**A change on an `anthropic_federation_rule_workspace`.** This resource enables a federation rule in one workspace in addition to the one named by the rule's own `workspace_id`. The change appears when someone disabled the rule in that workspace, and the next apply enables it again. To see who disabled it, consult the Compliance API, which records the change and its author. While the rule's `applies_to_all_workspaces` is `true`, such a change only edits the `workspace_ids` list, and the rule stays enabled everywhere.

**A successful `terraform destroy` after a memory store was archived.** Success here doesn't mean that the store is gone. Terraform stops managing an archived store, so the store and any documents still inside it remain. List stores with `include_archived` to get the ID, and delete the store through the API.